**Can I get Claude's response piece by piece in Ruby instead of waiting for the whole thing?**

Yes. The Anthropic Ruby SDK streams responses using Server-Sent Events (SSE). Call `messages.stream` with `max_tokens`, `messages`, and `model`, then iterate over the returned stream with `each`:

```ruby
anthropic = Anthropic::Client.new
stream = anthropic.messages.stream(
  max_tokens: 1024,
  messages: [{role: "user", content: "Hello, Claude"}],
  model: Anthropic::Model::CLAUDE_OPUS_5_6
)

stream.each { |message| puts(message.type) }
```

The block runs once for each event in the stream. This example prints the `type` of every event, which lets you see what kinds of events arrive during a response.